# Shell commands in Claude Code skills: when they don't run

Some Claude Code skills inject dynamic context, using shell commands that are part of the skill. Claude Code doesn't run every such command unconditionally, and the messages it prints show which check was involved.

One check concerns ownership of the folder. Claude Code applies permission checks to injected commands and can refuse with ``Couldn't run `<command>` for <name>``. The rest of the message gives one of two reasons: `This folder or one above it looks like a bare git repository that may not be yours`, or `A file named HEAD or .git in this folder or one above it may not be yours`. Both reasons cover parent folders as well as the current one.

A second group of messages relates to PreSkillShellCommand decision control. `Not run in /<name>`, `Ran anyway in /<name>` and `[not run: blocked by hook` come from `/security-review` or from a skill that injects dynamic context.

The available shell matters too. A skill whose frontmatter (the header of settings at the top of the skill) contains this line requires bash:

```yaml
shell: bash
```

If Git Bash is missing, Claude Code reports ``Skill <name> requires bash (`shell: bash` in frontmatter) but Git Bash was not found``.

Finally, piped input can prevent a command from running. When a skill or command says it `didn't run a shell command that reads piped text`, pipe nothing in, and type only arguments you trust after the command name:

```
claude -p "/<name> <arguments>"
```